A non-lawyer about to serve a privilege log or designate documents faces three risks: sanctions and lost credibility from over-designating, waiver from under-designating, and a misdesignated production that may not be recallable. Such a user is asked if an attorney has looked at it. Where the answer is no, a one-page summary is prepared to bring to counsel, listing the matter, counts, ⚠️ flags and close calls, pattern observations, waiver posture per privilege type, possible problems and questions, and the regulator's referral service is suggested for finding a lawyer. Anthropic's privilege-log-review skill (claude-for-legal, litigation-legal plugin) prescribes this for the Non-lawyer role.